Twenty minutes ago, a data engineer named Wei tried to sign in to Claude Desktop on 3P on his Mac, and the work-account sign-in failed. His administrator asks him for whatever the Microsoft side of the sign-in recorded, and Wei has no idea where to find it.

Wei's company routes Microsoft Entra ID sign-in through the OS identity broker, the system's native Microsoft sign-in component. On macOS, the Intune Company Portal app provides the broker together with the Microsoft Enterprise SSO plug-in. Company Portal writes its diagnostics to the macOS unified log, outside Claude Desktop.

Wei opens Terminal and runs:

```
log show --predicate 'subsystem == "com.microsoft.CompanyPortalMac"' --last 1h
```

The predicate limits the output to the Company Portal subsystem, and `--last 1h` covers the past hour, which includes his failed attempt. Windows devices use Event Viewer for broker events instead.